Will a backup model still have its tools? The builder of a market-research agent asks this before enabling retries, since the agent leans on server tools, an MCP server, and compaction during long jobs.

With server-side fallback (beta, Claude API), server tools, the MCP connector, and the advisor tool all carry over to a fallback attempt, and the fallback model can call them. Compaction and context editing carry over as well, with one exception: if a summary is declined, that summary doesn't fall back to another model.

The agent's loop needs a closer look. The tool runner works with `fallbacks` when the request isn't streamed, but a stream can fail after a fallback. The builder runs the tool runner without streaming for requests that include `fallbacks`.